**I copied a working example of a self-expiring system message, yet the API says "Extra inputs are not permitted" about `clear_at`. What did I leave out?**

The beta header. Turn-scoped system messages in the Claude Messages API are in beta, and `messages.3.clear_at: Extra inputs are not permitted` is the error returned when a request uses `clear_at` without `mid-conversation-system-clear-at-2026-08-21`. Send that value in the `anthropic-beta` header. In the Python SDK, call `client.beta.messages.create` and pass:

```python
betas=["mid-conversation-system-clear-at-2026-08-21"],
```

One platform differs. With the InvokeModel API on Amazon Bedrock (`bedrock-runtime`), the value goes in the `anthropic_beta` array of the request body instead of a header.